Two values travel in the query string when the Zoom plugin's example opens a WebSocket to Zoom: the subscription ID and the OAuth access token. They are named `subscriptionId` and `access_token` and are appended to `wss://ws.zoom.us/ws`.

```javascript
const accessToken = await getAccessToken();
const subscriptionId = process.env.ZOOM_WEBSOCKET_SUBSCRIPTION_ID;

const wsUrl = `wss://ws.zoom.us/ws?subscriptionId=${subscriptionId}&access_token=${accessToken}`;
```

The token comes from the example's `getAccessToken` helper and the ID from an environment variable. This URL is assembled inside `connectWebSocket`, in the plugin's guide on retrieving meeting details and subscribing to events.